**Suspicious API activity that persists after deleting a key**

Imagine that you suspected a Claude API key was compromised, deleted it in the Claude Console, and still see API activity that looks suspicious. At this point the matter should go to Anthropic. The same holds if something else about the incident worries you. For continuing suspicious activity and for other concerns alike, the group to contact is Anthropic's Support team.